**Can my agent phone a friend? It sometimes stalls halfway through a hard task in Claude Managed Agents, and I'd like it to get a second model's opinion without ending its turn.**

Give it an advisor. In Claude Managed Agents (beta), an agent's `multiagent` block has an `advisor` member that names a model the session's primary thread can consult mid-turn for strategic guidance. The primary thread is the session's main conversation, as opposed to threads that run delegated work. Typical uses are planning an approach, getting unstuck, and reviewing work before finishing.

```json
{"type": "enabled", "model": "<model id>"}
```

That object is the value of `advisor`, with your chosen model ID filled in. The agent's own model must not be more capable than the advisor model, and the pairing is validated when you save the agent.